Claude scaled to serve millions of TurboTax customers during peak tax season, according to Anthropic's Intuit case study. The case study calls this scale a necessity, because the days on which people file their taxes are concentrated. It also states that Intuit could depend on Claude's safety, security and reliability when delivering performance to its end customers.